**Q: Our tool assigns numbers to Zoom Phone shared line groups and sometimes clears them all out. Does the "unassign all" call need a special scope beyond the one for removing a single number?**

It doesn't. According to the Zoom plugin's granular OAuth scopes reference in anthropics/knowledge-work-plugins, the Shared Line Group endpoints "Unassign a phone number" and "Unassign all phone numbers" both use `phone:delete:shared_line_group_number:admin` or `phone:delete:shared_line_group_number:master`.

The assigning side uses the same resource with the `write` action: "Assign phone numbers" maps to `phone:write:shared_line_group_number:admin` or `phone:write:shared_line_group_number:master`. So your tool's three operations are covered by one write scope and one delete scope.